Choosing a prompt cache lifetime for all of Claude Code's requests takes two keys, because one key alone leaves some requests on their default lifetime. The main conversation follows `promptCacheTtl`, while subagents and other requests outside it follow `subagentPromptCacheTtl`. To give your conversation an hour, accepting the higher cache write rate of that lifetime, while subagents get five minutes, use this on Claude Code v2.1.242 or later:

```json
{
  "promptCacheTtl": "1h",
  "subagentPromptCacheTtl": "5m"
}
```